Low thinking effort on Claude 4.6 models used fewer total output tokens than turning thinking off entirely in Anthropic's end-to-end UI automation tests. Anthropic attributed this to the model making fewer mistakes and needing fewer retry cycles. Accuracy at low effort matched or slightly exceeded accuracy with no thinking. The result was reported on May 13, 2026 in the article "Best practices for computer and browser use with Claude."